**Must I move to the beta client to mark something for caching in Java?**

My service calls Claude through `client.messages()` today. A colleague says adding `CacheControlEphemeral`, or touching the `StructuredMessage` classes, means migrating the whole thing to beta. True?

**Answer:** No migration is needed for those types. In the Claude API Java SDK, `CacheControlEphemeral` and the family of classes whose names begin with `StructuredMessage` (written `StructuredMessage*`) are non-beta. They live in `com.anthropic.models.messages`, the package that goes with `client.messages()`, which is the path you already use.

```java
import com.anthropic.models.messages.CacheControlEphemeral;
import com.anthropic.models.messages.MessageCreateParams;
```

Keep the non-beta `MessageCreateParams` shown here. The package `com.anthropic.models.beta.messages` is the one for calls through `client.beta().messages()`.